A doctoral student planning a thesis on how people learn to work with AI wants to know which questions remain open after Anthropic's AI Fluency Index, a baseline study of Claude.ai conversations published in February 2026.

In that report, Anthropic said it planned to extend the analysis in three directions. The first was cohort analyses, comparing new users with experienced ones to understand how familiarity with AI correlates with fluency development. The second was qualitative research on the behaviors that aren't directly observable in Claude.ai conversations. The third was causal questions, such as whether encouraging iterative conversations leads to greater critical evaluation, or whether other interventions could encourage it more effectively.

These were plans as of February 2026, not results. The student can cite them as gaps that the first study left unanswered and frame her own questions against them.